Anthropic's code migration process, described in its July 16, 2026 Claude Code guide, is built so that drift has nowhere to hide. Reviewers cite the rule behind every finding, which turns a violation into a queue item instead of a quiet divergence. When an agent hits an edge case, the fix becomes a rule that every subsequent agent follows.